**Top-decile cache reads by agent type**

The top decile of agent-loop organization-days (one organization's usage on one day) on the Claude API in August 2026 read 95.9% or more of input tokens from the prompt cache for coding. For support, research, data and other agents the threshold was 94.2% to 94.8%. About 72% of coding organization-days read at least 80%. A separate six-hour sample of coding requests with 25 or more prior tool calls split into 92% read, 7% write and under 1% uncached.